An HR director worries that employees will resent a new AI assistant, and he asks whether any company has measured how its staff felt after trying one. GitLab's experience with Claude for Work offers a figure. Anthropic's Claude Enterprise case study on GitLab reports that 98% of the GitLab team members surveyed said they were satisfied or very satisfied with Claude for Work.

Three conditions belong with that number when he repeats it. It comes from GitLab's initial pilot program. It covers the team members who were surveyed. And it combines two answers, "satisfied" and "very satisfied," into one share. An accurate sentence for his memo would be that 98% of surveyed GitLab team members in the initial pilot were satisfied or very satisfied with Claude for Work.